`--base-url` and `ANTHROPIC_BASE_URL`, the usual host overrides of the Anthropic CLI (`ant`), aren't used when the CLI is working with Claude Platform on AWS (supported from `ant` 1.42.0). The AWS gateway URL has overrides of its own, the flag `--aws-base-url` and the variable `ANTHROPIC_AWS_BASE_URL`. Note also that the subcommand `ant beta:worker` doesn't read the AWS settings.